When a new advisor sees the sample reply from CAISey, CAIS's assistant, the text should be CAISey's own wording. Claude is instructed to drop the list of follow-up topics that CAISey attaches and to omit any line concerning how the information may be used. These display instructions come from `providers/cais/new-advisor-example.md`, the CAIS onboarding rules in Anthropic's Claude for Financial Advisors plugin.